**How does the Cookbook's RAG eval decide whether an answer is right? Is it string matching?**

No, it uses a model as the grader. In the end-to-end evaluation of the Claude Cookbook's retrieval augmented generation (RAG) guide, published July 2, 2024, a Claude judge reads each generated answer next to a reference "correct answer" and compares the two. The recorded run used Claude 3.5 Sonnet as that judge. Its verdict comes back as XML: a `<content>` element that holds an `<explanation>` with the reasoning and an `<is_correct>` element set to `true` or `false`. Here is one recorded verdict, shortened to its first sentence:

```xml
<content>
<explanation>The Generated Answer is correct as it captures the essential meaning of the Correct Answer.</explanation>
<is_correct>true</is_correct>
</content>
```